**What exactly does the Claude API compare when it decides whether an old `thinking` block is still good?**

It compares two descriptions of the conversation. On models with preserved thinking, such as Claude Mythos 5.2 or Sonnet 5.5 and later, every `thinking` block has a `signature` recording where it came from: the top-level `system` prompt, the set of `tools`, every message before the block, and the model that wrote it. When you replay the transcript in a later request, the API rebuilds that record from what you just sent and requires a match. On a mismatch, the reasoning after the changed point is lost (`drop_block`) or the request fails (`error`). Whether the current model can read the block at all is decided by a separate model check.